A contractor new to Zoom development has two practical questions on his first morning. Where does he register the app that he has been hired to build, and where can he turn when he gets stuck?

According to the Zoom plugin's `build-zoom-team-chat-app` skill, Zoom apps are created and managed in the Zoom App Marketplace at `https://marketplace.zoom.us/`. That answers the first question.

For help, the skill separates its channels by purpose. The Developer Forum at `https://devforum.zoom.us/` is the place to ask questions, while Developer Support at `https://devsupport.zoom.us` provides official support. It also lists GitHub Discussions at `https://github.com/zoom` for community support.

The contractor can set up and manage his app in the Marketplace, bring general questions to the forum, and use the support site when he needs an official channel.